**Claude Code sessions that cannot be resumed after time offline**

Sessions in Claude Code can end while a machine is offline, and the server can clean up their environment in the meantime. With that environment gone, the affected sessions cannot be picked up again. The network error describing this outcome reads `N sessions ended while this machine was offline — the environment was cleaned up on the server and can't be resumed.`